Dmitri, who looks after workstations at an animation studio, plans to save time by copying one certificate and key pair to every machine. On his first computer, he also finds that the private key won't export from the system's store.

Claude Desktop on third-party (3P) needs the client certificate and private key as PEM files when the gateway requires mutual TLS (mTLS), because sessions run on Claude Code, which reads them from files. Three rules apply to those files. Read access should be limited to the users who run Claude Desktop on the device. Each device should get its own certificate, since commands in a Code session may be able to read the files, which rules out Dmitri's shared pair. And when the key can't be exported from the operating system's certificate store, he issues a separate certificate as files.